`response.Content` in the Claude API C# SDK holds blocks that are unwrapped before any text is read. Each entry's `.Value` returns the underlying block, so a `System.Linq` chain can project to `.Value` and keep only the `TextBlock` items. For one entry at a time, `block.TryPickText(out var text)` does the test instead.

```csharp
using System.Linq;

foreach (var text in response.Content.Select(b => b.Value).OfType<TextBlock>())
{
    Console.WriteLine(text.Text);
}
```